**I assumed going through AWS or Google Cloud meant a totally different retention policy than the direct Claude API. True?**

That depends on which product you mean. Claude Platform on AWS and Claude Models on Google Cloud (Anthropic managed) both follow the same data retention policy as the first-party Claude API, and Anthropic is the data processor on both. Zero data retention (ZDR) is available on each of them on request: contact your Anthropic account representative. It's enabled per organization, so a new organization needs it enabled again.

Your assumption fits two other products better. On Amazon Bedrock and Claude Models on Google Cloud (Google managed), the cloud provider is the data processor, and you should consult that provider's retention and compliance documentation.